A research computing coordinator, Oskar, keeps a hand-updated spreadsheet of the limits set on each lab's workspace, and it keeps going stale. His institute uses Claude on Google Cloud (Anthropic managed), and he would rather query the current values with one command.

The List Workspace Rate Limits endpoint supplies them. On Google Cloud (Anthropic managed), the whole curl command is:

```bash
curl https://claude.googleapis.com/v1/projects/$ANTHROPIC_GOOGLE_CLOUD_PROJECT/locations/global/claudeOrganization/invoke/v1/organizations/workspaces/$WORKSPACE_ID/rate_limits \
    -H 'anthropic-version: 2026-10-21' \
    -H "Authorization: Bearer $(gcloud auth application-default print-access-token)"
```

Oskar sets two variables, `ANTHROPIC_GOOGLE_CLOUD_PROJECT` for the Google Cloud project and `WORKSPACE_ID` for the lab's workspace. The command sends two headers: the API version and a bearer token printed by `gcloud`. With no `limit` query parameter, every matching entry arrives in a single page. Only workspace-level overrides are listed unless he also passes `include_inherited=true`, which adds the values inherited from the organization.